**First week with Claude Managed Agents. When does a tool call stop and need a yes or no from my code, and how do I give it?**

There are two situations. One is the `always_ask` permission policy, under which the call needs your permission. The other is the `auto` policy, but only when the server reaches no determination about the call.

In both cases you answer by posting a `user.tool_confirmation` event that grants or refuses permission and carries the call's `tool_use_id`. An approval looks like this:

```json
{
  "type": "user.tool_confirmation",
  "tool_use_id": "sevt_01XYZ...",
  "result": "allow"
}
```

Subagents in a multiagent session work the same way, and the server routes your answer to the right thread. Managed Agents is in beta and requires the `managed-agents-2026-04-01` header.